Two flows connect a Zoom Marketplace app configuration to the developer's code: OAuth install with token exchange, and webhooks delivered as `POST /zoom/events`. On the receiving side is a Node.js/TypeScript app whose module clients deal with events through `webEventConsumer` and reach the Zoom APIs through the `endpoints.*` REST wrappers. This arrangement is the Zoom Rivet architecture model given in the rivet-sdk skill, part of the partner-built Zoom plugin in anthropics/knowledge-work-plugins.